**Q: A colleague told me to open the diagnostic report in Claude Desktop and click Send to Anthropic, but I see no such button. How do I share the report?**

**A:** Your colleague is describing an older version. In third-party (3P) deployments, Claude Desktop v4.16336.0, released on 2026-11-03, removed the Send to Anthropic button from the diagnostic report. To share a report, go to Help > Troubleshooting > Generate Diagnostic Report and export the report to a file. You can then pass that file to whoever needs it.